**Compacting a coding agent that has a dozen tools**

*Our agent can write files and run tests. For the summary call, do I send the tool list or an empty one? I'm nervous about either choice.*

Send the full list. An on-demand compaction request (beta on the Claude API, header `compact-2026-09-04`) should use the same system prompt and tools as the rest of the conversation. There's no risk to your files, since the summarization call reads the tool definitions and never runs a tool. Matching matters on models with preserved thinking, where a mismatch invalidates the thinking in any turns that you keep. Two related rules apply to agents. A `tool_choice` of type `any` or `tool` is rejected on a compaction request. And if the last `assistant` turn ends in a tool call, supply that turn's tool results first.